**Alt text for forty thousand archive entries**

A local history society's website needs a short description for each catalog entry in its archive. The volunteer developer wrote a loop that sends one request to Claude, waits for the reply and sends the next. Nobody is watching the screen, and the results are not needed until the site relaunches next month. The budget is the real constraint.

Batch processing on Claude Platform suits this job. It takes many Messages API requests together in one batch, processes them asynchronously and charges half the standard price. Asynchronous means the results come later and not as an immediate reply to each request.

The developer keeps one Messages API request per catalog entry and submits them as a batch in place of the loop. A feature where a visitor waits for an answer is a poor match for an asynchronous batch.